**Which MCP servers does a delegated agent use?**

It uses the ones in its own agent config. In a Claude Managed Agents (beta) multiagent session, where a coordinator hands tasks to other agents, each agent works with the model, system prompt, tools, MCP servers and skills that were configured for that agent. Each also keeps a conversation history apart from everyone else's. The structure that holds this history and these settings, one context-isolated event stream per running agent, is called a thread.